To keep a release log, a developer at a sportswear brand wants to record who published each new Claude add-on, which build staff receive and what it contains, ideally without a second request.

The Plugins API for Claude Enterprise returns the plugin object from `POST /v1/organizations/plugins`. An excerpt of an example response:

```json
{
  "type": "plugin",
  "served_version_id": "pluginver_01Km7tL4pR9xF5sU2zV3jP6q",
  "served_version_pinned": false,
  "latest_version_id": "pluginver_01Km7tL4pR9xF5sU2zV3jP6q",
  "owner": { "type": "organization" },
  "marketplace_id": "marketplace_01Lp8uM5qS1yG6tV3aW4kQ7r",
  "created_by": { "type": "api_actor", "api_key_id": "apikey_01Nq9vN6rT2zH7uW4bX5mR8s" },
  "organization_installation_preference": "available",
  "organization_installation_preference_inherited": true,
  "reach": "remote"
}
```

The served version (what members get) and the latest version share one `pluginver_` ID, because the first version is both. The plugin is not pinned yet, and the organization owns it. `created_by` identifies an API key, through `api_key_id`, rather than a person. The full object also has `components`, which lists items such as skills and MCP servers, each with a `type`, `name` and `description`.